Rising token costs and weaker results in a very large repository can come from one cause: the context window is crowded with unrelated instructions and file reads. This can happen when defaults meant for smaller projects are applied to millions of lines of code or to a monorepo holding many packages. Size itself is not a limit for Claude Code. What individual developers and engineering teams need to do is configure it so that Claude stays focused on the code involved in the task.